Deadlines decide what a quality manager sees first in Claude for Manufacturing: items carrying a customer-escape clock lead, ordered soonest deadline first, and everything else follows by age. Each row reports the NCR (nonconformance report), part, lot, status, 8D step, owner, due, escape clock and age in days. Monospaced type marks the NCR, part and lot numbers, and a missing owner is written out as "unassigned" instead of an empty cell. These rules define the open items table on the plugin's Quality Register.